**IT pushed a file called `managed-mcp.json` yesterday, and this morning my project's MCP servers are gone from Claude Code. Can I get them back with a command-line flag?**

No. That file gives your administrator exclusive control over MCP (Model Context Protocol) servers, starting from your next launch of Claude Code. From then on you can't use the servers in `.mcp.json`, in `~/.claude.json` or in plugins. You also can't add servers with the `--mcp-config` CLI flag.

You may notice missing claude.ai connectors too. The file suppresses the connectors that Claude Code fetches itself, unless the administrator allows them alongside the managed set.

Servers defined in `managed-mcp.json` or provided through the `managedMcpServers` managed setting do load, so ask your administrator about adding the ones you need.